Teams that already keep a list of trusted skill registries, or an allowlist or blocklist, don't have to retype it when setting up the Legal Builder Hub. Pasted text or a file path is accepted, and answering "no" brings in the default. From an uploaded file, the registry URLs and the allow and block entries are pulled out, checked with the user, written to `allowlist.yaml` and then summarized in the practice profile. The `legal-builder-hub` plugin's `cold-start-interview` skill raises this ahead of its five practice questions.